Which models can members use under Anthropic's business associate agreement (BAA) when they run Claude Code or Claude Cowork locally? Anthropic's answer, for HIPAA-ready Claude Enterprise plans that have requested and received the local coverage, is the group it calls Covered Models. One model that Anthropic names as belonging to that group is Claude Fable 5.